**Questions and answers: content quality on the AirOps platform**

*What does AirOps do, and for whom?*
AirOps is a North American software startup. Marketing teams at Ramp, Kayak, Chime, Carta, Rippling and other companies use it to learn how their brand shows up in AI search and to create content that wins more visibility.

*What is Claude's role?*
Claude does two jobs on the platform. It generates long-form content, and it evaluates content before it ships.

*Why does AirOps need a model for evaluation too?*
Each piece of content is scored against dozens of checks ahead of publication. Examples include paragraph structure, source citations, and whether the core answer shows up within the first 150 words. The platform therefore needed a model able both to write to those standards and to assess content against them.

*How is the work divided inside an agent?*
Sub-agents from the Claude Agent SDK take on subtasks such as research, drafting and evaluation, and each has its own isolated context window. Hooks add determinism and validation at chosen points in a workflow, leaving behavior autonomous elsewhere. CEO Alex Halliday called sub-agents a must-have for managing the context window and named context management as the single biggest contributor to improved quality.

*What results have customers seen?*
Anthropic's case study on AirOps reports three. Chime recorded a 3x citation increase and an 89% reduction in content creation time. Carta quadrupled quarterly top-of-funnel output from 5 articles to 20, a 300% content velocity increase, with a 75% citation rate on AirOps-built pages. At LegalZoom, Reddit response workflows that had taken 48 hours dropped to under 30 minutes.